A property-management company runs an assistant that drafts replies to tenant emails. Most sessions should use the newest configuration, the month-end run should stay on one known version, and an experiment needs a different prompt.

Claude Managed Agents (beta, header `anthropic-beta: managed-agents-2026-04-01`) covers all three cases through the `agent` field of the CreateSession request. An agent is the stored configuration, and a session is one run of it. The field takes three forms:

- A string ID, such as `"agent_abc123"`, is shorthand for the latest version.
- `{type: "agent", id, version}` names a specific version.
- `{type: "agent_with_overrides", id, version?, ...}` applies session-local overrides, with `version` optional.

The month-end request uses the second form:

```json
{
  "agent": { "type": "agent", "id": "agent_abc123", "version": 4 },
  "environment_id": "env_abc123"
}
```

For the prompt experiment, the third form carries a `system` override for that session.